Priya runs a Go job that processes an agent's stored memory. On some nights she wants the result written to a fresh copy so she can compare it with the original. On others she wants the existing memory changed directly, with no second copy to track.

The feature involved is dreaming, which the Anthropic Go SDK (anthropic-sdk-go) began supporting in version 1.57.0, released on 2026-07-10. The choice Priya wants arrived a month later: version 1.63.0 (2026-08-10) added `output_behavior` to dream creation. It selects between two outcomes: creating a new memory store, or updating the input memory store in place.

Versions 1.57.0 through 1.62.0 support dreaming but predate `output_behavior`, so Priya needs 1.63.0 or later and sets `output_behavior` when she creates each dream.